A recipe-assistant service licensed to meal-kit brands has registered each brand with Anthropic and saved the `uprof_` IDs. Its Claude API message calls still go out unchanged, so none of the traffic is tied to a brand.

Creating a user profile, the record of an end customer, is only the first step. The ID must be sent as the `anthropic-user-profile-id` header on every request for that customer, and a request with no profile isn't attributed to anyone. The SDKs and the CLI have a `user_profile_id` argument for this, in each SDK's casing. In the Python SDK, with `profile` as the brand's created profile:

```python
message = client.messages.create(
    model="claude-opus-5-6",
    max_tokens=16000,
    messages=[{"role": "user", "content": "Hello"}],
    user_profile_id=profile.id,
)
```

Amazon Bedrock differs: there the ID is a top-level `user_profile_id` body field, on the models and endpoints that take it.